A documentary researcher, Amara, needs footage of a particular public figure at a conference on a specific day. Down the hall, her colleague Felix wants an illustration to carry the mood of a product campaign. Their requests differ, yet one tool covers both.

Getty Images' listing in the Claude marketplace says its MCP server can query the company's full library of photography, illustrations, and footage by keyword, event, date, or person. The listing describes two aims: imagery that matches real-world moments, which is editorial content, and imagery for brand-driven creative work. Amara can give Claude the person's name, the event, and the date. Felix can describe the campaign idea in keywords. Both need an existing Getty Images Premium Access subscription or Editorial Subscription permission to use the server.